A gardening-advice app for US customers keeps getting planting calendars written for other parts of the world. The developer wants the agent's searches to know roughly where users are, without rewriting every query by hand.

In Claude Managed Agents, the `web_search` tool of `agent_toolset_20260401` takes a `user_location` setting on its `configs` entry. Its `type` is `"approximate"`, and it has four optional fields: `city`, `region`, `country` and `timezone`. At least one of the four must be given, so an object with only `type` is not enough. `country` is a 2-letter uppercase ISO 3166-1 code (`US`, not `us`), and `timezone` is an IANA name.

```json
{
  "type": "web_search",
  "name": "web_search",
  "enabled": true,
  "user_location": { "type": "approximate", "country": "US", "timezone": "America/Los_Angeles" }
}
```

A country that the search provider does not support, or an invalid IANA time zone, is rejected when the configuration is submitted.